Claude for Manufacturing takes two steps to start, according to Anthropic's Claude changelog. A user installs the Claude for Manufacturing plugin, then tells Claude, "Set us up." The plugin can be installed on the Team and Enterprise plans, and it contains 17 skills and four connectors for drafting quotes, quality reports, and supplier requests.